# How to run batched sentiment analysis on a Zoom RTMS transcript

The partner-built Zoom plugin in anthropics/knowledge-work-plugins has an RTMS skill whose AI Integration Patterns file, `skills/rtms/examples/ai-integration.md`, contains JavaScript examples built on the `@zoom/rtms` package. Among them are real-time sentiment analysis, audio recording with gap filling and multi-format transcript output. The steps below follow the sentiment example.

**1. Filter the webhook.** Inside `rtms.onWebhookEvent`, return early unless the event is `meeting.rtms_started`, `webinar.rtms_started` or `session.rtms_started`. Then create `new rtms.Client()`, register callbacks, and call `client.join(payload)` last. The recording and transcript examples follow the same order.

**2. Write the scoring function.** `analyzeSentiment(text)` sends a POST request to OpenAI's chat completions endpoint and returns the content of the first choice. A comment in the code says that any sentiment API (OpenAI, HuggingFace, etc.) can be used.

```javascript
async function analyzeSentiment(text) {
  const response = await fetch('https://api.openai.com/v1/chat/completions', {
    method: 'POST',
    headers: {
      'Authorization': `Bearer ${process.env.OPENAI_API_KEY}`,
      'Content-Type': 'application/json'
    },
    body: JSON.stringify({
      model: 'gpt-3.5-turbo',
      messages: [{
        role: 'user',
        content: `Analyze sentiment (positive/neutral/negative): "${text}"`
      }]
    })
  });
  const data = await response.json();
  return data.choices[0].message.content;
}
```

**3. Batch the segments.** A segment is one piece of transcript delivered to `client.onTranscriptData`. The example does not score segments one at a time. It decodes each buffer as UTF-8, keeps the text in an array, and waits until ten segments have arrived. It then joins them with spaces, scores the combined text, logs the answer and empties the array.

```javascript
let recentTranscripts = [];

client.onTranscriptData(async (buffer, timestamp, metadata) => {
  const text = buffer.toString('utf8');
  recentTranscripts.push(text);

  if (recentTranscripts.length >= 10) {
    const combinedText = recentTranscripts.join(' ');
    const sentiment = await analyzeSentiment(combinedText);
    console.log(`Sentiment: ${sentiment}`);
    recentTranscripts = [];
  }
});

client.join(payload);
```